**Q: I thought system instructions could only be set at the start of a Claude API conversation. How do I add new ones halfway through?**

Use mid-conversation system messages. This feature lets you append a system message partway through a conversation, on models that accept it, so check first that your model does. A variant called turn-scoped messages also exists and has its own beta header. If you use prompt caching, note that mid-conversation system messages have a documented effect on the prompt cache. Anthropic's documentation for the feature on platform.claude.com shows how to append the message, lists the models that accept it, gives the beta header for turn-scoped messages, and describes the cache effect.